While designing a search index over employees' Claude conversations, a data engineer starts sketching separate parsers: one for ordinary tools, one for MCP connector calls, one for tools that run server-side. The schema keeps growing.

Most of that work is unnecessary with the Claude Compliance API. Its local session messages endpoint, `GET /v1/compliance/apps/sessions/local/{session_id}/messages`, returns transcripts of sessions on users' machines for Claude Enterprise organizations. It normalizes MCP tool calls and results, and most server tool calls and results, into the same `tool_use` and `tool_result` blocks used for other tools. One parser for those two shapes handles them.

Any other block type appears as a placeholder reading `[<block type> content not shown]`. An image, for example, arrives as a `text` block reading `[image content not shown]` with `truncated` set to `true`. The indexer should recognize that pattern so placeholders are not indexed as words someone wrote.